What happens in your product when `claude-opus-5-6` declines a request? Settle that before the migration ships, and put a fallback in place. Every project moving Messages API code to Claude Opus 5.6 has this job, from those on Claude Opus 4.1 to those on Claude Opus 5.5 or Claude Sonnet 5.6. The step is known as planning for refusals, and setting up the fallback is part of it.